A new operations lead at a family-run moving company inherits a short, plain template for job ads. Nobody has told him why it looks the way it does. When he asks for help posting a dispatcher role, should his template win, or the fuller layout that the hiring tool includes?

In the job-post-builder skill of Anthropic's small-business plugin, his template wins unless he chooses to add to it. The skill's `gotchas.md` file states that "The user's format is the source of truth," meaning it takes priority over the skill's reference layout in `job-post-structure.md`. The file explains that overriding the format silently may conflict with internal HR or legal standards the user hasn't mentioned.

In practice, the file tells Claude to map the existing format against the reference, identify missing sections, and ask one question about whether to add them or keep the current format.